Bash and MCP servers serve two different needs in Claude Managed Agents, the beta service that supplies the harness and infrastructure for running Claude as an autonomous agent. Bash is a built-in tool that runs shell commands, and those commands execute in the sandbox, which may be Anthropic-managed in the cloud or self-hosted. MCP servers are the way to connect to external tool providers. An agent's definition includes its tools and MCP servers alongside the model, system prompt and skills.